**Q: I maintain a library in my spare time, so I'm curious: what does Anthropic say it does for open-source security, and why does it bother?**

Anthropic's stated reason is that "the internet runs on critical software maintained by people with limited resources." On its cybersecurity solutions page it describes three things it does in response. It extends access to capable models. It funds the foundations behind that critical open-source software. It also discloses vulnerabilities responsibly when Claude finds them. Supporting open-source security is one of three parts of Anthropic's commitment to cyberdefense, alongside defending mission-critical systems and advocating for policy that backs defenders.